**One credential, several workspaces**

Hana's platform team holds a credential that covers several workspaces, and her Ruby jobs need to state which workspace each call is meant for.

The fit is the `workspace_id` request option, which version 1.69.0 (2026-09-04) of the Anthropic Ruby SDK added for multi-workspace credentials. Hana upgrades to at least that version and sets `workspace_id` in the request options of her calls.

Two other changes in 1.69.0 may help her colleagues. Usage reports gained Claude Tag category and user breakdowns, for anyone who wants Claude Tag usage split those two ways. The release also raised the Managed Agents vault refresh token limit to 8192 characters, which matters when a long refresh token has to be stored in a vault. The figure of 8192 is still a limit, counted in characters.